Sprint planning at a furniture manufacturer stalls on one ticket: "Stamp product-line codes on our claude.ai projects from the ERP." The company is on Claude Enterprise, but the developer won't estimate the work until he knows that the company may use the API at all.

The ticket calls for the Admin API for project tags, which lets an organization's systems put labels such as `cost_code` set to `CC-4410` on claude.ai projects so that reports group spend by code. It is in beta, and only eligible Claude Enterprise organizations get it, so the plan name alone doesn't answer his question.

The place to check is the Claude Help Center article "Track spend by cost code with project tags", at https://support.claude.com/en/articles/18251257-track-spend-by-cost-code-with-project-tags. If the company turns out to be eligible, it has access with nothing to turn on.